Exactly one account can put charges on customers who have linked their Claude organizations to a developer's app. It is non-human, it belongs to the developer's Claude organization, and the back end uses it to send Claude API requests on behalf of customers such as Acme. A request carrying a customer's own OAuth access token is treated as coming from it, for that customer alone. Linked billing (beta) calls this identity the operator service account.